**Q: If I run `/fast` in Claude Code while Claude is in the middle of working, does it speed up right away, and when am I charged?**

The running turn doesn't speed up. It completes at standard speed. The cost of first enabling fast mode, where the conversation so far is billed as a cache write at fast mode pricing, lands on the first request of your next turn.

Watch for one separate effect. Running `/fast` can also switch your model, and each model has its own prompt cache. When that happens, the model switch starts a fresh cache by itself, and it does so earlier: from the next request inside the turn that is still running, not at your next turn.